An automation script that Ravi wrote against the admin API of his company's Claude apps gateway keeps being rejected. He can't tell whether the key is wrong or never reached the server.

The gateway's `admin.denied` audit event, a single-line JSON record on stderr, settles it. It records a rejected admin-API auth attempt with the client IP, method, path, and a reason. The presented key material is left out, so Ravi finds his attempt by address and path. The reason is one of three:

* `invalid_key`: the `x-api-key` header matched no configured key.
* `bearer_rejected`: the request had only an `Authorization` header, and it didn't verify as a gateway session in `admin.admin_groups`.
* `no_credentials`: both headers were missing.

If Ravi sees `no_credentials`, neither header arrived. If he sees `invalid_key`, the key arrived but isn't one that the gateway has configured.